`anthropic_federation_issuer`, `anthropic_service_account` and the other federation and service account types can't be seen by a login or federation profile that lacks the `org:admin` scope. When a plan, apply or destroy with Anthropic's beta Terraform provider reaches them on the Claude API under such a credential, it stops with an error and keeps them in state. The error doesn't show that the resources are gone, so `terraform state rm` must not be used to clear it.